Preparing a research readout on an IT admin console, a designer fills a slide with a customer's remark, puts the customer's first name under it, and titles the slide "Finding 1." The synthesize-research skill in Anthropic's product-management plugin would change three things.

It says good direct quotes, meaning verbatim statements that illustrate a point, are specific and vivid rather than generic, so a bland remark should give way to one with concrete detail. It says to attribute a quote to a participant type rather than a name; its illustrative example is "Enterprise admin, 200-person team" in place of "Sarah". It also says that a quote is evidence, not a finding. The finding is the researcher's interpretation of what the quote means, so the slide needs that interpretation stated, with the quote beneath it as support.